**Probing quality above the grid without expecting savings**

About 7× the eventual winner's cost is what one measured Claude migration paid for the tier above the default top row, and that tier has more than once cost more than the top row's medium-effort cell. A cost-reduction search therefore uses it to probe quality and keeps it outside the model × effort grid, subject to a per-workload cost-plausibility screen that settles the question. Where a model lineup has one, this above-grid extension is the frontier tier.